The mcp-builder skill's evaluation guide, in Anthropic's anthropics/skills repository, has troubleshooting advice for connection errors when running `evaluation.py` against an MCP server. For the STDIO transport, it advises verifying that the command and arguments are correct. For SSE/HTTP, it advises checking that the URL is accessible and the headers are correct. It also says to ensure any required API keys are set in environment variables or headers.